A recruiting platform shows a status badge for each agent task, and the developer updates it with whichever notification came in last. Now and then the badge is wrong: a credential vault that was removed reappears as "archived," because the removal notice arrived first.

Claude Managed Agents webhooks come with no ordering guarantee. A `.deleted` event can arrive before the `.archived` event for the same resource, and `session.status_idled` may arrive before `session.outcome_evaluation_ended`. Arrival order says nothing dependable about what happened first.

Treat each delivery as a prompt to look, and drive state from the resource you fetch. In the Python SDK, with `event` returned by `client.beta.webhooks.unwrap()` for a session event:

```python
session = client.beta.sessions.retrieve(event.data.session_id)
update_badge(session)  # application code
```

Deletion events such as `vault.deleted` leave no object to fetch. Treat those as final, even when an `.archived` event turns up later.